An enterprise analytics vendor is scheduling a release and has blocked out time for Anthropic to approve its customer-billing integration, plus more for a rebrand later on. Anthropic sends this vendor invoices for its API usage, which changes the plan.

The integration is a Linked billing app, part of the Claude Platform OAuth beta, which lets customers link their organizations and be charged for requests billed to them. Such an app ordinarily goes to Anthropic for review when published, and again when a live app's name, logo, homepage or redirect URIs change. For an organization with invoiced billing, neither review happens: Anthropic doesn't review the app at publishing, and no change to the live app starts a review. The vendor can take both waiting periods off its calendar, and the rebrand's new name and logo won't be sent for approval.